Who sends the continuation decides which cost control applies to a paused Claude turn. An application that resumes each pause in its own code totals `usage` and stops at a limit it picked. An application that lets the SDK continue the turn automatically has a different setting to configure: the number of follow-up calls is governed by the SDK's limit on resuming requests. Setting that limit is the way to control spend for automatic resumption in the Resumable Messages beta.